Staying ahead of attackers whose methods keep evolving is the reason Anthropic gives for investing, at every model release, in more sophisticated automated systems that discover attacks, carry out red-teaming and build stronger classifiers. Its defenses handle current prompt injection attacks (hidden instructions that try to misdirect an AI agent), the company said, but it called the problem a moving target. Anthropic made these statements when Claude in Chrome became generally available in August 2026.